A test sign-in confirms that a Sign in with Claude OAuth app (beta) and its sign-in code work before you publish. Perform it as one of the app's test users, since nobody else can sign in while the app is in testing. Check two things. On Claude's approval page, your app's name should be displayed. In the token response that your app receives, there should be an `id_token`.